`model` is one of the frontmatter fields that a Claude Code plugin slash command supports, frontmatter being the settings between the `---` lines that open the command file. It overrides the model used for the command. The reference in example-plugin's `example-command.md`, in anthropics/claude-plugins-official, offers "haiku", "sonnet" and "opus" as example values. The example command in that file documents the field without setting it in its own frontmatter.